Server-to-Server OAuth, abbreviated S2S OAuth, can reach the Zoom Whiteboard MCP (Model Context Protocol) gateway and can complete protocol discovery through `tools/list`. The Whiteboard MCP reference in the partner-built Zoom plugin for Claude attaches a warning to this: execution of the Whiteboard read tools must be validated separately for your app. Reaching the gateway and running a read tool are treated as two distinct checks.